**Upgrade checklist: Anthropic Java SDK 2.0.0 to 2.5.0**

A project moving across the summer 2025 releases of anthropic-sdk-java can use this list to see what became available and what deserves a test.

**2.1.0 (2025-06-11)**
- The client gained the `text_editor_20250429` tool.
- It also gained `fine-grained-tool-streaming-2025-05-14`.

**2.3.0 (2025-08-05)**
- The model `claude-opus-4-1-20250805` (Claude Opus 4.1) was added.
- Older deprecated models were removed. Search the codebase for references to old models and confirm that each still compiles.
- A newer text editor version, `text_editor_20250728`, was added. Code written for 2.1.0 may still name `text_editor_20250429`, so decide which version the application should request.
- A retryable exception was introduced, which is worth reviewing alongside existing error handling.
- Configuration widened: HTTPS config options appeared, and env could be configured through system properties.
- `QueryParams#put(String, JsonValue)` and `Headers#put(String, JsonValue)` were added, and additional multipart body props could be set.
- Compatibility with ProGuard was ensured, so projects that run it should rebuild and test.

**2.5.0 (2025-08-12)**
- The `context-1m-2025-08-07` beta was added to the SDK's betas. A project that stops at 2.3.0 or 2.4.0 predates it, even though those releases are at most a week older.

Among these three releases, the removal of deprecated models in 2.3.0 is the change that took something away; the other entries added tools, a model, a beta, client options or compatibility.